The head of litigation at an insurer worries that a serious dispute could be sitting in her team's records with no law firm assigned, and that a weekly email routine would never touch it.

The `/oc-status` skill, part of the litigation-legal plugin in Anthropic's claude-for-legal repository, drafts status requests by default only for matters that have an outside counsel firm and lead in the log. Its run summary, `_summary.md`, therefore ends with an Anomalies section:

```markdown
## Anomalies

- Matters without outside counsel assigned: [list — if any are high/critical risk, flagged]
- Matters with outside counsel but no email in log: [list]
```

The first list names matters with no outside counsel assigned and flags any that are high or critical risk. The second names matters that have outside counsel but no email address in the log, which a Gmail draft needs.